**Q: I don't want traces from the Anthropic C# client on Google Cloud. Is downgrading to a version from before the tracing feature my only way out?**

No downgrade is needed. The native OpenTelemetry tracing that arrived in version 0.2.0 (2026-10-14) of Anthropic.GoogleCloud, the Anthropic C# SDK's Google Cloud package, came with two ways to disable it, and either one was enough. The first was to initialize the client with this option:

```csharp
OpenTelemetry = false
```

The second was to set this variable:

```
ANTHROPIC_OPEN_TELEMETRY=false
```

Choose the client option when you want the decision visible where the client is created in your C# code. Watch the spelling, since the option is `OpenTelemetry` as one word, while the variable has an underscore between `OPEN` and `TELEMETRY`.